The `scroll` tool belongs to the browser toolset of the Claude Messages API, and it scrolls at a position in the browser viewport. Its input type, `BrowserScrollInput`, carries a `scroll_direction` whose value is one of "up", "down", "left" or "right", along with a `target`. That target must be a coordinate target, the `BrowserCoordinateTarget` type, which gives a point in viewport pixels.

```json
{
  "scroll_direction": "down",
  "target": { "type": "coordinate", "x": 400, "y": 300 }
}
```